**Q: We never stream. Do we need any filtering step before putting a fallback response into the next request's history?**

No. With server-side fallback, the Claude API beta that retries refused requests on another model, edits to the assistant turn matter only after a refusal partway through a stream. That is the situation that leaves blocks ahead of the last `fallback` block, the marker of a handover between models.

A non-streaming response puts its `fallback` blocks first and the fallback model's content after them. Everything after the last `fallback` block is kept, so you send the turn back unchanged, with the `fallback` blocks in place.

If you adopt streaming later, `text` blocks are still kept wherever they sit. Requests that enable Resumable Messages follow different rules about which blocks stay in `content`.